**Q: I'm new to Allotrope and need to convert both plate reader and qPCR exports. What schemas should I be looking at?**

The ASM schema overview in the instrument-data-to-allotrope skill, part of Anthropic's bio-research plugin, covers both. ASM is the Allotrope Simple Model, a JSON standard for lab instrument data.

For plate readers the schema is `plate-reader/REC/2024/06/plate-reader.schema.json`. Its key fields are `absorbance`, `fluorescence`, `luminescence`, `well-location` (A1-H12) and `plate-identifier`.

For qPCR, the schema lives under `pcr` rather than a folder named qPCR: `pcr/REC/2024/06/pcr.schema.json`. Its key fields are `cycle-threshold-result`, `amplification-efficiency`, `melt-curve-datum` and `target-DNA-description`.